**Can I pre-approve a tool call or supply a tool result up front when I create a Claude Managed Agents session?**

Not through `initial_events`, the list of events seeded at session creation in Claude Managed Agents (beta). The events `user.tool_confirmation`, `user.tool_result` and `user.custom_tool_result` all respond to an agent turn, and no agent turn exists yet at creation, so they're rejected. For a similar reason `user.interrupt` is rejected: there is no turn to stop.

One more exclusion catches people who also use scheduled deployments. A session's `initial_events` don't accept `system.message`, unlike the `initial_events` of a scheduled deployment. What remains is `user.message` and `user.define_outcome`, the only two types that a session accepts there.